# How to prepare production traffic for a move from Claude Opus 5 to Claude Fable 5.2

Some of the work in moving Messages API traffic from `claude-opus-5` to `claude-fable-5-2` concerns the account and the budget rather than request code.

**1. Settle data retention before anything else.** Claude Opus 5 can run under a legacy zero data retention (Legacy ZDR) arrangement. Claude Fable 5.2 requires 30-day retention, and it is unavailable under Legacy ZDR unless Anthropic expressly authorizes it. If your organization has Legacy ZDR, either enable 30-day retention for the workspace or confirm eligibility with your Anthropic account team.

**2. Look at your rate limits.** Claude Fable 5.2 has its own rate limit, separate from Claude Opus 5's, and its token limits are lower at each tier. Check them before production traffic moves.

**3. Change the model ID**, shown here in Python:

```python
model = "claude-opus-5"  # Before
model = "claude-fable-5-2"  # After
```

**4. Write down both price lists.** The Claude Opus 5 prices also hold for Claude Opus 4.8.

| USD per million tokens | Claude Opus 5 and Claude Opus 4.8 | Claude Fable 5.2 |
|---|---|---|
| Input | $5 | $8 |
| Output | $25 | $40 |
| Prompt cache reads | $0.50 | $0.20 |

**5. Measure again after the move.** The effort parameter controls how deeply Claude Fable 5.2 thinks. Repeat your effort sweep, the comparison across effort levels, on your own evals, and take new baselines for cost and latency. If you keep fast mode (`speed: "fast"`), baseline cost against the fast mode prices.

**6. Review inherited instructions.** System prompts, skills and other instructions designed for earlier models need a check when they are carried over to Claude Fable 5.2.